How does a Go service react differently to a mistyped Claude model ID (404) and a rate limit (429) when both produce one error type? It declares a variable for the API error, unwraps the returned error into it, and compares the status number, leaving a default case for other API errors. Backing off helps with an ordinary rate limit, not with a spend-cap 429. In the Claude API Go SDK the pieces are `errors.As`, `*anthropic.Error` and `StatusCode`:

```go
_, err := client.Messages.New(ctx, params)
if err != nil {
    var apierr *anthropic.Error
    if errors.As(err, &apierr) {
        switch apierr.StatusCode {
        case 404: // wrong model ID or resource
        case 429: // wait, then try again
        default: // any remaining API error
        }
    }
}
```